Every night, Priya's data-labeling pipeline submits a large bulk job to Claude. Her scheduler downloads all of the organization's caps and then throws away everything unrelated to bulk processing with a few lines of filtering code.

The Claude API can filter for her. List Organization Rate Limits (`GET /v1/organizations/rate_limits`, in the beta organization API) takes an optional `group_type` query parameter that narrows the entries to one type of rate-limit group. It accepts six values: `"batch"`, `"files"`, `"model_group"`, `"skills"`, `"token_count"` and `"web_search"`.

For her nightly job, Priya asks for `batch`:

```bash
curl "https://api.anthropic.com/v1/organizations/rate_limits?group_type=batch" \
    -H 'anthropic-version: 2026-10-21' \
    -H "Authorization: Bearer $ANTHROPIC_API_KEY"
```

A teammate interested only in model families would send `group_type=model_group` instead. Since the parameter is optional, leaving it off applies no filter by group type.